To decide whether his chatbot should run a function, Tomasz searches Claude's reply text for phrases like "let me check." The trick misfires both ways, and his logistics bot sometimes stops early or keeps going when it is finished.

The Claude API already reports this directly. Every response message has a `stop_reason` field, and when Claude decides it needs to call a tool, the field is set to `"tool_use"`. Any other value means Claude is asking for no tools, so the conversation loop can end. In Python, where `response` is the message returned by the Claude API, Tomasz replaces his phrase matching with this check inside the loop:

```python
if response.stop_reason != "tool_use":
    break  # Claude is done, no more tools needed
```

When the value is `"tool_use"`, the loop continues, runs the requested tools and calls Claude again.